Prompt caching in Claude for Foundation Models is automatic. The beta Swift package, which lets apps use Claude through Apple's Foundation Models framework, applies caching on its own, and the app writes no code to turn it on. It also gives the app no controls over it. The cache TTL (time to live) is not configurable, and neither is the placement of cache breakpoints, because Apple's provider protocol has no representation for prompt caching controls.